**Q: `served_version_pinned` is `true` on our plugin. I told my manager that nothing can reach members now unless CI promotes it. Was I right?**

Only partly. In the Claude Enterprise Plugins API, pinning keeps members on one version while new builds are checked, and the pin always holds back your own uploads: each one is stored without being served until you promote it.

That guarantee doesn't fully extend to claude.ai. A version that an administrator saves there is not always held back by the pin and can become the served version. A pipeline should therefore keep its own record of the version it wants served and send `POST /v1/organizations/plugins/{plugin_id}` with that `served_version_id` on every run, which sets the pin through the API again.